The `.claude/skills` directory at the root of a GitHub repository is where Claude Managed Agents (beta) looks for skills when that repository is mounted in a session. Any skills stored there are loaded as part of the mount. Discovery runs a single time for each session and uses the state of the repository that was checked out at session start.